Web search is a Claude capability that does two things: it lets Claude search the web, and it lets Claude read linked pages. The search results count toward usage. Anthropic described the feature this way in a December 16, 2026 changelog entry for Enterprise accounts, which announced that web search would be turned on by default.